Long content in a Claude Cookbooks notebook can be broken up with visuals, and an image placed inline is favored over a link that sends readers to external content. Authors also have latitude in shaping the core sections, which might offer an architecture overview, present a whole project, or work toward a larger project. These permissions and the inline-image preference are set out in the cookbook-audit skill's style guide in the anthropics/claude-cookbooks repository.